**Pricing advisor consultations without your own rate card**

Teams that track model spend often keep a table of per-token prices and multiply token counts by it. For advisor consultations in the Claude Managed Agents beta, where a working model asks a stronger model for guidance mid-turn, that table is unnecessary. The platform prices each consultation's tokens at the advisor model's public list price and returns the result on the consultation's thread, next to the raw `input_tokens` and `output_tokens` counts. The field that holds the priced figure is `usage.list_cost`.